**When Claude asks for a tool, I figured I could just append my tool output to the conversation and skip Claude's own reply. Is that right? Rebuilding it block by block looks tedious.**

Keep the reply, and add it first. In a manual tool loop with the Anthropic Go SDK, the assistant response is appended to the history before you process any tool calls, so your results follow the assistant message that requested them.

No block-by-block copying is required. `client.Messages.New` returns a `Message`, the history holds `MessageParam` values, and `ToParam()` converts one to the other in a single call:

```go
// resp comes from client.Messages.New
messages = append(messages, resp.ToParam())
```

Place that line right after the error check, ahead of stop-reason handling and tool execution.